# Worked example: summarizing a session from the Archive Session response

A developer archives a session titled "Order #1234 inquiry" with the Managed Agents beta of the Claude API and wants a short summary of what it used and how it was evaluated. The session object in the response supplies the data.

**Locating the fields.** Three top-level fields matter here: `usage`, `stats` and `outcome_evaluations`. They sit beside `id` (`sesn_` prefix), `agent`, `archived_at`, `async_tools`, `budget`, `created_at`, `environment_id` (`env_` prefix), `metadata`, `resources`, `status`, `title`, `type`, `updated_at`, `vault_ids` (`vlt_` prefix) and `deployment_id`.

**Consumption.** The example `usage` object reads:

```json
{
  "active_seconds": 0,
  "cache_creation": {
    "ephemeral_1h_input_tokens": 0,
    "ephemeral_5m_input_tokens": 0
  },
  "cache_read_input_tokens": 0,
  "input_tokens": 0,
  "list_cost": {"amount": "2500", "currency": "USD"},
  "output_tokens": 0,
  "server_tool_use": {"web_fetch_requests": 0, "web_search_requests": 3}
}
```

From it the developer records three web search requests and no web fetch requests. `list_cost.amount` arrives in quotation marks as a string, so a parser has to read it as one.

**Time.** `active_seconds` appears in both `usage` and `stats`, but `duration_seconds` appears only in `stats`.

**Result.** The `outcome_evaluations` list has one entry of type `outcome_evaluation`, with `outcome_id` `outc_011CZkZRSw2kEfs6ncTVmjxP`. Its `description` is "Produce a 2-page summary as summary.md", its `result` is `satisfied` at `iteration` 0, its `completed_at` is `2026-03-15T10:02:31Z`, and its `explanation` is "All five sections present with inline citations."